**The single biggest practical risk in design-space-explore**

Real production CAD models often lack proper parametric structure, meaning their geometry does not reliably follow the dimensions that appear to control it. That is the claim Anthropic's Claude for Manufacturing plugin makes about many such models, and the plugin declines to treat it as a rare exception. For the design-space-explore skill, which generates design variants, no other practical risk is rated higher. The claim appears in the skill's reference file on the parametric check, `parametric-check.md`.